To keep an agent's cloud sandbox on Claude Managed Agents (beta) from reaching more hosts than its task requires, state the network policy explicitly whenever an environment is created. Leaving it out is risky because the environment might then be `unrestricted`. The field to include in every create request is `networking`, spelled `Networking` in C# and Go. Set it to the `limited` type and name just the needed hosts under `allowed_hosts`, which Java and PHP call `allowedHosts` and C# and Go call `AllowedHosts`.